The Claude Help Center's list of current beta and research preview features spans seven categories: API and developer, Claude Code, Artifacts, Enterprise admin, Connectors, Projects and Meetings. Each entry also shows a status, and for every one of them that status is Beta. Although research preview appears in the list's name, no entry is marked with that label.